**A trivia company's question bank comes back partly empty**

Once a quarter, a pub quiz company generates huge question banks with batch requests. Its job came from Claude Sonnet 5, sends the `output-300k-2026-03-24` beta header and sets `max_tokens` to 200,000. On Claude Sonnet 5.6 the batch is created without complaint, yet the large requests produce no questions.

Extended batch output isn't available for Claude Sonnet 5.6, and that header doesn't raise its output limit. The API still creates the batch, but each request over the limit gets an `errored` result.

The fix is to keep `max_tokens` (Java and PHP: `maxTokens`; C# and Go: `MaxTokens`) at 128,000 or less and split longer output across requests, for example one per quiz category. Code from Claude Sonnet 5.5, Claude Sonnet 4.6 or Claude Haiku 5.5 needs the same check.